When a support team publishes an article about a known bug, the first line can read "Some users are experiencing [symptom]. Here's what we know and how to work around it." When it answers a common question instead, the article can start with "[Question in the customer's words]? Here's the answer." These are the known issue and FAQ openings that Claude uses under the opening sentence formula of `/kb-article`, a skill for drafting knowledge base articles in Anthropic's customer-support plugin (knowledge-work-plugins repository).